Dispatchers complain that Oleg's freight-matching agent, built on the Claude API, is slow, and his only data is one total duration per job. He needs to know where the seconds go.

The Claude Cookbook's latency optimization notebook breaks a task down like this:

TTLT ≈ calls × TTFT + output tokens ÷ OTPS + additional client- or server-side latency

TTLT (time to last token) is the seconds per task. TTFT (time to first token) is the wait before a model call starts responding, and it is paid once per call. Dividing output tokens by OTPS (output tokens per second) gives the time spent writing. The last term covers time outside the model, such as tool lookups or network hops.

Oleg lowers TTLT by working on each term: fewer calls, a shorter wait per call, fewer output tokens, faster generation, or quicker lookups in his carrier database.